Trustfull, a fraud intelligence platform built on signals from phone numbers, email addresses and IP addresses, names five areas where its intelligence is used. According to its listing on the Claude marketplace, fraud teams apply it across account creation, account takeover, payments, merchant risk and ongoing investigations.